The scope of a no-PHI record, Anthropic's record that a customer confirmed an organization doesn't process protected health information (PHI), is the full organization. For Enterprise Frontier Safeguards (EFS, in beta) on Claude Platform, this means a dedicated workspace for PHI isn't sufficient, even one with EFS off. Workloads that involve PHI run in another organization, one that doesn't get EFS.